Sellers who want Etsy pricing worked out from the prices of their own listings can connect their shop to a plugin in the Claude marketplace. The same plugin can be used to check free shipping and to check Offsite Ads, which carry an Etsy fee on an order. That plugin is Product Pricing for Etsy, and its listing presents the shop connection and these checks as options for the seller.